**The `workspaces` object of a new telemetry destination**

The optional `workspaces` object in a `platform_telemetry_destination_created` activity states which workspaces the telemetry destination covers. Anthropic's Compliance API (`GET /v1/compliance/activities`) records only its `type`:

- `"all"`: every workspace of the organization.
- `"include"`: the workspaces on the destination's list.
- `"exclude"`: every workspace but those on its list.

The object does not hold the list. Workspaces that the same request put on it are recorded as separate workspace_added activities (`platform_telemetry_destination_workspace_added`).